SEP-2260, the Model Context Protocol (MCP) proposal created 2026-02-16 that ties server requests to a client request, assessed its backward-compatibility impact as minimal to none. It gave two reasons. First, sampling (a server asking for LLM assistance) and elicitation (a server asking for user input) stayed fully supported within tool execution, resource reading and prompt handling. Second, research on GitHub turned up a single implementation that sent standalone server requests, and that implementation belonged to the proposal's own author.